**Blocking spin-off sessions across a managed fleet**

A hotel group's endpoint engineer pushes settings to office Macs with an MDM profile, while the developers' machines get their configuration from a bootstrap server. Management wants Claude to stop launching extra sessions for tasks on both groups of devices.

In Code in Claude Desktop on third-party (3P), those extra sessions are nested sessions: separate sessions that Claude starts for a task. The engineer blocks them through the `disabledBuiltinTools` key, which removes tools, by adding two names:

- `mcp__ccd_session__start_session`
- `mcp__ccd_session__hand_off_to_session`

The names belong where each device gets its configuration. For the office Macs, she adds them to the MDM profile. For the developers' machines, she adds them to the bootstrap server's response. After that, Claude can't start a nested session, even when a user asks for one or from inside a nested session.